# Protecting secrets from sandboxed commands in Claude Code

The `sandbox.credentials` setting in Claude Code declares which credential files and environment variables to keep from commands that run in the Bash sandbox. It is an object with six keys: `preset`, `files`, `envVars`, `allowPlaintextInject`, `awsPairs` and `sigv4`. An entry identifies a file by `path` or a variable by `name`, and gives it a `mode`. With the setting unset, the only protected places are the common credential locations that Claude Code hides by default, a list that `preset` controls.

## The two modes

Mode `deny` withholds the secret. For a file, it hides the contents. For a variable, it removes the variable from the environment that Claude Code starts sandboxed commands with.

Mode `mask` swaps the value for a placeholder. The command sees only the placeholder, and the sandbox proxy puts the real value into outbound requests.

## An example

These entries deny the PostgreSQL password file and the `GITHUB_TOKEN` variable:

```json
{
  "sandbox": {
    "credentials": {
      "files": [{ "path": "~/.pgpass", "mode": "deny" }],
      "envVars": [{ "name": "GITHUB_TOKEN", "mode": "deny" }]
    }
  }
}
```

The two entries are enforced differently. File denial belongs to the filesystem layer, so `~/.pgpass` loses this protection when filesystem isolation is disabled. The `envVars` entry continues to apply in that case.

## Where the setting can go

User, project, local and managed settings files all accept `sandbox.credentials`. Some parts are narrower: Claude Code honors `mask` entries, `allowPlaintextInject`, `awsPairs` and `sigv4` only from user settings, managed settings and the `--settings` flag. The `preset` key has a scope of its own, user or managed.